The `allowed_hosts` list covers more than the sandbox when a Claude Managed Agents (beta) environment uses `limited` networking. It applies to the web search and web fetch tools too, although both run outside the sandbox. If no hosts are listed, those tools return no pages or search results. An agent that uses either tool needs the hosts it depends on added to the list. The Java and PHP SDKs spell the name `allowedHosts`, while C# and Go use `AllowedHosts`.